To get a spoken prompt to Claude from the iOS or Android app, begin in a new chat and look at the right side of the chat input field. The microphone icon there starts the speech input, and the arrow icon sends what was said. Microphone first, then speech, then arrow: that sequence is how the dictation feature is used in Claude for iOS and Claude for Android.